A language school wants one "person" column in its table of cloud conversations with Claude, whether a teacher opened the conversation on the web or called Claude from Slack. Reading a single field leaves many cells blank.

The Compliance API remote session list (`GET /v1/compliance/apps/sessions/remote`) records the person in one of two places. User-owned sessions identify the owner in `user` and leave `started_by_user` as `null`. Agent-owned sessions, such as a Claude Tag session started by a Slack mention, have a `null` `user`, and `started_by_user` identifies the human who started the session when one is recorded.

```python
person = session["user"] or session["started_by_user"]
```

In this Python line `person` can still be `None`, because a Claude Tag session may have no recorded starter, so the column needs an "unknown" display. Access requires Claude Enterprise and a Compliance Access Key with the `read:compliance_user_data` scope.